**Q: My cleanup job retries on timeouts. If it archives the same Claude API service account twice, will the second call fail or overwrite the archive date?**

Neither happens. Archiving a service account with `POST /v1/organizations/service_accounts/{service_account_id}/archive` is idempotent, meaning that repeating the call leaves the result unchanged. When the service account is already archived, the Claude API returns it with its original `archived_at` timestamp.

Suppose the first call set `archived_at` to `2019-12-27T18:11:19.117Z` and your job never saw the response. The retry returns the service account with that same `2019-12-27T18:11:19.117Z` value, not the time of the retry. Your job can therefore repeat the request after a timeout without first checking whether the earlier attempt went through. Each attempt needs an OAuth access token with the `org:admin` scope.